**Q: I've been trying the feature where Claude Code subscribes to MCP server events. Can I treat its current behavior as final, and who do I tell when something goes wrong?**

Don't treat it as final. Subscribing to events from Model Context Protocol (MCP) servers was announced on December 15, 2026 as an opt-in beta in Claude Code, and Anthropic says the beta may change as it learns from user feedback. For problems, the channel Anthropic names is GitHub. Its request reads, "If something breaks or could work better, open an issue on GitHub." That covers outright failures as well as suggestions about parts of the MCP events beta that work but could be improved.